Before approving a plan, an engineering manager named Kwame asks his team to justify their choice of authentication for a job that automates the company's own Zoom account. He wants the benefits and the catch in a few lines.

The team chose Server-to-Server (S2S) OAuth, and the OAuth flows guide in the Zoom plugin, a partner-built Claude plugin in anthropics/knowledge-work-plugins, lists three advantages for it. It is simple, with no redirect URIs and no user interaction. It is secure, because credentials are stored server-side only. It is account-wide, with a single token for all account operations. The guide attaches one caveat: there is no refresh token. When the 1-hour access token expires, the backend requests a new one, and the guide suggests caching it with a TTL. Kwame's team therefore has to plan for repeated token requests.